A research agent at a market analysis firm runs web lookups for hours on Claude Opus 5.5, and it relies on context editing, a Claude Platform feature. The team now wants to point the agent at `claude-opus-5-6` through the Messages API.

One migration check fits this setup exactly: confirm that the agent saves its tool results, meaning the outputs that its lookups and other tools return. The check is conditional, so it concerns only agents that use context editing.

It applies when the starting model is Claude Opus 5.5, Opus 5, Opus 4.8, Opus 4.7, Opus 4.6, Opus 4.5, Opus 4.1, Sonnet 5.5 or Sonnet 5. Since this team starts from Claude Opus 5.5, it should run the agent on Claude Opus 5.6 in a development environment and verify the saving behavior before switching production traffic.